**What loads only after a skill triggers**

The instructions and guidance for using a skill are not read up front. They are written in Markdown and get loaded after the skill triggers, if they are loaded at all. Those instructions form the required body, and they come paired with required YAML frontmatter holding two mandatory fields, `name` and `description`. Frontmatter and body together make up SKILL.md, as laid out by the skill-creator guide in Anthropic's financial-services repository.